Breweries using a batch-log analysis tool pay for their own AI usage. Plain questions about fermentation notes go through, but requests that run billable code to crunch the numbers return a 400 whenever the brewery is marked as the payer.

Linked billing, a beta feature of Claude Platform OAuth, can charge a customer only on certain endpoints. The Messages API (`/v1/messages`) can bill a linked customer, except for requests that use billable code execution. OpenAI SDK compatibility (`/v1/chat/completions`) can bill one as well. Message Batches and Claude Managed Agents can't. The fix is to send the code execution requests as ones that the tool's operator pays for, with `bill_to` set to `self` or without `billing_policy`. That fallback is unavailable to an organization that Anthropic has limited to billing customers. To ask for another endpoint, the developer contacts Anthropic support.